Nobody on the team behind a ski-resort chatbot is sure their identity provider's signing keys can be fetched from outside the company network. They would like to find out before the Claude Console fills up with half-working resources.

The **Connect workload** wizard for Workload Identity Federation includes an optional **Verify issuer** step for this. After entering the issuer configuration, select **Verify issuer**. It performs a dry run, and the wizard has created nothing at that point.

The check confirms that Anthropic can fetch and parse the JWKS, the set of public keys used to verify JWT signatures, from the URLs entered. Reachability problems and configuration mistakes surface early, so the team can correct a URL and try again. A real token exchange from the chatbot is tested in the wizard's next step, once the issuer, service account, and federation rule exist.